**Rehearsal notes for a community theater**

Amateur theater groups use a scheduling app that sends a Claude-written summary after each production meeting. The app's developer wrote the summary instructions, and users cannot touch them. One director asks for a field to describe, in her own words, how her summaries should read. Another wants to type corrections and have the text reworked.

Claude Platform separates promptable from non-promptable offerings by what end customers can do. The current feature is a typical meeting recap, non-promptable for limited instructions, because only the developer writes the instructions and end customers can't add to or change them. A recap is promptable if end customers can get open-ended output by tailoring the instructions in their own words, prompting edits to the recap, or opening a chat. Both directors' requests are on that list, so granting either in a way that yields open-ended output makes the recap promptable.